A network administrator keeps a spreadsheet of the hosts that Claude Code sessions' outbound requests are matched against. His script appends the host names from every change it sees, and the list now contains hosts that were dropped weeks ago.

The script misreads how agent proxy rules change. An agent proxy rule decides what happens to a session's outbound requests that match it. The Compliance API feed at `GET /v1/compliance/activities` reports rule changes under three types: `ccr_agent_proxy_rule_created`, `ccr_agent_proxy_rule_updated` and `ccr_agent_proxy_rule_deleted`.

An update replaces everything the rule matches and does. The host name patterns in a `ccr_agent_proxy_rule_updated` event are therefore the rule's complete set after the update, not a list of additions. His script should overwrite that rule's hosts on each update event and drop the rule on a delete event.